# Code review: a runbook for resuming scripted Claude Code runs

The pull request proposes this routine:

```bash
# on the build server
claude -p "Summarize the failing tests"

# some weeks later, on a laptop
claude --resume    # pick the build server's session from the list
```

**Comment 1: the session won't be in the list.** The `claude --resume` picker leaves out sessions created with `claude -p` or the Agent SDK. Resuming one requires its ID, which for a non-interactive run is the `session_id` field of the `--output-format json` output. The first command should request that format and keep the result.

**Comment 2: wrong machine.** Transcripts are stored locally. Even with the right ID, resuming on the laptop yields `No conversation found with session ID: <session-id>`. The resume has to happen on the build server, where the session ran.

**Comment 3: "some weeks later" may be too late.** Claude Code removes transcripts after the retention period, 30 days by default. Once the transcript is deleted, the same error appears, so the runbook should state that limit.

**Comment 4: mention the exit code.** When no saved transcript matches the ID, `claude --resume <session-id>` prints the error and exits with code 1.

Suggested revision, with both commands on the build server:

```bash
claude -p "Summarize the failing tests" --output-format json > run.json

# read session_id from run.json, then, within the retention period:
claude --resume <session-id>
```